Workloads at a shipping-port logistics firm get their identities from SPIFFE. An engineer connecting a container-manifest checker to the Claude API opens the **Connect workload** wizard in the Claude Console, scans the provider choices, finds no SPIFFE tile, and assumes a static key is the only option left.

SPIFFE works with Workload Identity Federation through the **Custom OIDC** choice, which serves any other standards-compliant provider. Okta belongs there too.

The named tiles are GitHub Actions, AWS, Google Cloud, Microsoft Entra ID, and Kubernetes. Picking one saves typing: it prefills the pattern for the issuer URL (the exact `iss` value in that provider's JWTs) and the match fields those JWTs support. For the manifest checker, the engineer selects **Custom OIDC** and continues to the guided fields for issuer configuration, match conditions, and resource names.